`platform_workspace_created` is the Claude Compliance API activity logged when a workspace is created. `workspace_id` gives the tagged ID of the new workspace. Optional fields add detail, including `name`, `display_color` as a hex code, and `external_key_id`, the tagged ID of the customer-managed encryption key that the workspace uses. A workspace with no such key has no `external_key_id`, as in this excerpt:

```json
{
  "type": "platform_workspace_created",
  "workspace_id": "wrkspc_01HX...",
  "display_color": "#ACA1CC"
}
```